# Three levels of upkeep: store, memory and version

Maintenance of memory in Claude Managed Agents happens at three levels. Memory stores are in beta, and each level has its own calls.

## The store

A store is the container that sessions attach. Six operations manage it: `create`, `retrieve`, `update`, `list`, `archive` and `delete`. The last two deserve care. `archive` makes the store read-only and is one-way. `delete` is permanent and takes all memories and versions along with the store.

Capacity is measured here too, at 10,000 memories per store. Four practices keep usage well below that number and ease recovery on reaching it: build small, focused stores; condense or prune before a store fills up; attach a fresh store once the old one has grown beyond its useful scope; and reserve `read_write` access for sessions that actually add memories.

## The memory

A memory is one entry at a `path`. Pruning works at this level, through `DELETE /v1/memory_stores/{memory_store_id}/memories/{memory_id}`, and targets stale or redundant entries.

| SDK | Method |
| --- | --- |
| Python, Ruby | `client.beta.memory_stores.memories.delete()` |
| Java | `client.beta().memoryStores().memories().delete()` |
| PHP | `$client->beta->memoryStores->memories->delete()` |
| Rust | `client.beta().memory_stores().memories().delete()` |

## The version

A version is an immutable record of one change. Versions belong to the store, so pruning a memory doesn't delete them. Removing text from that history is the job of redact, which was built for compliance workflows: removing leaked secrets, removing PII, and fulfilling user deletion requests. Redact scrubs the version's content and leaves the record of who did what and when. The current head version of a live memory is off limits to it until a new version is written or the memory is deleted.